Priya's company has expanded into another state. While working in the litigation-legal plugin, she adds the new jurisdiction and wonders whether she must repeat the edit in Anthropic's other claude-for-legal plugins.

She does not. Company name, industry, jurisdictions, practice setting and stage belong to a shared profile. The `/litigation-legal:customize` skill tells Claude to write changes to those fields here:

```
~/.claude/plugins/config/claude-for-legal/company-profile.md
```

That file sits one level above the litigation plugin's own config and is shared across all 12 plugins. Since the edit reaches beyond litigation work, the skill has Claude note it: "This change affects all 12 plugins — any plugin that reads your jurisdiction footprint now sees [new value]." The bracketed part is filled with what she entered.